Agent Skills, the MCP connector, and programmatic tool calling are three agent infrastructure features of Claude Platform, and none of them is available on the `bedrock-mantle` endpoint of Claude in Amazon Bedrock. The limitation applies to that endpoint, which serves the Messages API. It doesn't describe Claude Managed Agents on Amazon Bedrock, which has an endpoint of its own and a separate set of differences.